An animation studio's render farm is controlled by an in-house MCP (Model Context Protocol) server, and the operation that runs a command on a render node is simply called `bash`. The pipeline engineer wants a Claude Managed Agents agent (beta) to use it from a self-hosted sandbox, where her worker process forwards calls to the server.

That operation can't be declared under its current name. Wrapped MCP tools become custom tools, and a custom tool's `name` may not match a built-in agent tool such as `bash` or `read`. The SDK's MCP helpers keep the server's names as they are, so she renames it herself before declaring it:

```json
{
  "type": "custom",
  "name": "render_node_command",
  "description": "Run a command on a render farm node.",
  "input_schema": {
    "type": "object",
    "properties": { "command": { "type": "string" } },
    "required": ["command"]
  }
}
```

The tool her worker registers must carry the same new name as the declaration.